**Decision guide: several tool calls, at most one, or exactly one?**

A Claude API request with tools can be configured for three different call counts per response. The control is `disable_parallel_tool_use`, a flag placed inside the `tool_choice` object, combined with that object's `type`.

| What you need per response | Setting |
|---|---|
| Several calls when useful | Leave the default |
| Zero calls or one | Type `auto` with `disable_parallel_tool_use: true` |
| Exactly one call | Type `any` or `tool` with `disable_parallel_tool_use: true` |

*Do your requests benefit from multiple tools?* Change nothing. Claude 4 and later models already make parallel calls in that situation, and targeted prompting increases the likelihood on any Claude model.

*Should Claude take one step at a time but still be able to just answer?* Choose `auto` with the flag. A response then holds one tool call at most, and a plain text reply with no call is still allowed.

*Must every response contain a single call?* Choose `any` or `tool` with the flag. These two types rely on forced tool use, so check your model first. Claude Opus 5 (`claude-opus-5`) supports it, and in the Python SDK the argument to `client.messages.create` is:

```python
tool_choice={"type": "any", "disable_parallel_tool_use": True}
```

*Does your model lack forced tool use?* Such models reject the types `any` and `tool` with a 400 error. Fall back to the middle row of the table, `auto` plus the flag, and account for the fact that Claude may respond without calling a tool.